Claude 3.5 Sonnet is the Anthropic model that Lazy AI integrated into its app-building platform for coding tasks. According to Anthropic's case study of the company, the integration allowed Lazy AI to do three things: generate full-stack web apps from user prompts, automate cloud deployment processes, and improve code quality while reducing errors.